**After turning on context editing, I logged my `messages` list and every tool result is still in it. Is the feature broken?**

No, that is the expected outcome. Context editing on the Claude API, a beta enabled with the `context-management-2025-06-27` header, happens on the server. The API applies its edits, such as clearing old tool results or earlier thinking blocks, before the prompt reaches Claude. What changes is the context Claude receives. The history your application holds stays complete and unmodified, which is why your log still shows everything. You also have no reconciliation step to write: your copy does not need to be synced with the edited version that the API builds.